Long-running work can fall behind the repository it started from. Say a fix is merged on your Git host while an agent is still answering questions about the code: the sandbox keeps the older state, because a self-hosted Claude Managed Agents server doesn't update a session's clone. The remedy is an instruction to the agent to fetch newer commits.